A script at a translation agency fetches one documentation URL and hands it to a coding agent with the instruction "upgrade us to the newer Claude model." The agent reports that it received a list of links and no steps, and Giulia, who wrote the script, assumes the fetch is broken.

The fetch worked. The Claude Platform Migration Guide page is an index of per-model migration guides:

```
https://platform.claude.com/docs/en/about-claude/models/migration-guide.md
```

Using it takes two steps. First, read the index and find the entry for the target model, meaning the Claude model that the application is moving to. Second, fetch that model's own guide and work from it. Giulia changes her instruction so that it names the target model and tells the agent to fetch the matching guide after reading the list.